**I'm new to this and can only edit the system prompt, not the agent loop. Is there still a way to get progress notes from Claude Fable 5.2?**

There is. Put this sentence in your system prompt:

```text
Every few tool calls, give the user a one-line update on where things stand.
```

It's the fallback for two situations: your harness (the code running the tool loop) can't append a progress reminder, or your platform lacks mid-conversation system messages, which such reminders require. When Anthropic tested the sentence with Claude Fable 5.2 on workflow automation tasks, it cut most long silent stretches.

Apply the change to new conversations only. Resuming a stored conversation after changing `system` can fail the prefix check on Claude Fable 5.2, which returns a 400 error.